Before an Apple-platform app sends its first prompt to Claude through the Foundation Models framework, check that the Anthropic organization has credit available or a billing method that is active. Usage is charged to that Anthropic account, and standard API pricing applies. The request itself goes directly to the Claude API, with Apple outside the path and not seeing what is asked or answered. This is how the beta Swift package Claude for Foundation Models handles routing and payment.